A music-lesson planner is rebranding, and the new name is meant to stay secret until an announcement next month. A developer proposes saving it now, reasoning that nobody will see it before Anthropic's approval arrives.

That would reveal the name early. A change to a live Linked billing app, part of the Claude Platform OAuth beta, takes effect as soon as the Claude Console saves it, so customers see it before the review ends. The review runs after the save: the app's status reads **In review** in the meantime, and new connections are limited to test users until Anthropic approves. When the review ends, Anthropic usually emails the result to the person who saved the change. The developer should save the name only when it can be public. With invoiced billing, the change starts no review.